Priya leads a small studio that makes headset apps, and she wants her coding agent to be useful across the whole job, from starting a project to getting it ready for the store. She looks in the Claude marketplace and finds the Meta VR plugin, which provides agent skills for Meta VR and Horizon OS development.

According to its listing, the plugin helps a coding agent with Meta VR app debugging, performance analysis and project setup. The listing also names Unity and WebXR workflows, integration with the Spatial SDK and the Platform SDK, store submission checks, and metavr device workflows. That range matches Priya's need, since setup sits at one end of her list and submission checks at the other. To get it, she opens claude.com/marketplace/plugins/meta-vr and selects "Add to Claude".